# Worked example: a Max subscriber's usage bar over the Holiday 2026 promotion

Dana has been on Claude Max since October 2026, so she qualifies for the Holiday 2026 usage promotion, which makes usage go twice as far on Pro, Max, Ultra, Team and seat-based Enterprise plans. The percentages here are illustrative.

**December 21, 2026, 11am PT.** The offer starts without any action from Dana. Her weekly usage bar read 40% beforehand and still reads 40%, because limits don't reset when the promotion begins. Had she already been at a limit, it would have reset as usual.

**December 22.** She does work that would normally add 30 points to the bar. It counts half, so the bar moves to 55%. Her five-hour limit fills at half speed in the same way. A verified Ultra account has no five-hour limit, so there the offer would apply to the weekly limit.

**December 23.** Dana uses Fable, and that counts half as well, as it does on Max, Ultra and premium seats of Team and seat-based Enterprise plans. Her colleague on Pro gets no such benefit: on Pro and standard seats, Fable runs on usage credits, which the offer excludes.

**December 24.** Since her plan began before December 21 at 10am PT, Dana holds one limit reset, and she uses it ahead of the 11:59pm PT deadline. It clears her five-hour and weekly usage, with Fable usage included. The times at which her limits normally reset don't shift.

**January 3, 2027, 4pm PT.** The promotion ends, and work worth 30 points adds the full 30 points again.